**User-level configuration, plugins and launch location**

Claude Code has three approaches for sharing configuration across projects. User-level configuration means placing files in `~/.claude/agents/`, `~/.claude/output-styles/` or `~/.claude/settings.json`, which makes them available in every project. A plugin packages the configuration so that teams can install it. The third approach is to run Claude Code from the directory that contains the wanted `.claude/` configuration.